# Decision guide: do you rerun setup, and how?

After you edit a wrong domain or ID on a Claude Enterprise MCP tunnel, the install type determines whether the setup component runs again. Setup is the component that stored those values at its first run. Find the case that matches your install. Research preview tunnels qualify only on release 3.0.0 or later.

| Install | Rerun setup? | What to do |
|---|---|---|
| Your own server certificate, which includes every `kubectl apply` install | No, setup doesn't run | Check the certificate, then apply the change in the cluster or, on Docker Compose, host by host wherever `.env` or the token changed |
| Argo CD, setup-issued certificate | Yes | Remove the stored domain, then start a full sync at once with no `setup.force` |
| Helm without Argo CD, setup-issued certificate | Yes | Remove the stored domain, then run the prepared `helm upgrade` with `--set setup.force=true` |
| Docker Compose, setup-issued certificate, first host wrong | Yes | Remove the stored domain on the first host, then run setup at once |
| Docker Compose, setup-issued certificate, only an added host wrong | No | Fix that host alone |

For the fourth row, without a setup token for the correct tunnel, the commands in the deployment directory are:

```bash
sudo rm data/tunnel-domain
docker compose run --rm -T setup
```

For the last row, correct `.env` on the added host and give it a connect token if the ID is new. Then copy the first host's certificate to that one host, an action that also applies the change.